A custom skill's instructions say `$5,000`, someone selects the skill with `/` and types some words after it, and the `$5` turns into one of those words. This can happen in two products: Claude Code, at its prompt, and Claude Desktop on third-party (3P), in the app's message box. It concerns amounts that appear under the YAML frontmatter of `SKILL.md`, the skill's instruction file. The cause is that both products can read `$5` as an argument placeholder, unless the dollar sign is dropped or has a backslash in front of it.